**The `claude auth` subcommands**

`claude auth login`, `claude auth status` and `claude auth logout` are CLI subcommands of Claude Code. All three were added together in version 2.1.41, released on February 13, 2026. As their names indicate, they cover logging in, checking authentication status and logging out from the command line.

```
claude auth login
claude auth status
claude auth logout
```